A podcast studio's assistant, maintained by Noor, forwards whatever its connected servers return straight to the language model. That worked until a new server began answering with sound clips and pictures alongside words.

Tool results in the Model Context Protocol (MCP) are not limited to text. A `tools/call` result holds a `content` array, and each object in it has a `type` field that says what it is: `text` for text content, `image` for images, `audio` for audio, `resource_link` for resource links, and `resource` for embedded resources.

Not every model accepts all of these types, so an MCP client may need to handle content that its model does not support. For Noor, this means checking `type` on each content object before passing it along, and deciding in her client what to do with any kind that her chosen model cannot take.